**Clicking an image link in Claude: is that reported anywhere?**

So I asked Claude on our Team plan for some pictures of mid-century chairs, found one I liked and clicked through on its link. Then I wondered whether anybody outside Claude gets told about that click.

**Answer:** Bing does, in anonymized form. Claude's image search results are powered by Bing Image Search, and clicking a URL associated with an image sends anonymized click data to Bing. That data is subject to Microsoft's privacy policy. Your prompt about the chairs was not sent, since Claude turns queries into generic search requests for Bing. Enterprise users get the same handling after an Owner or Primary Owner has enabled image search results.